On his first week at a company with a Claude Team plan, Oren tries to link the design team's asset server to his claude.ai account from the terminal. Claude Code answers `Claude Code didn't find that address` and stops.

On Team and Enterprise plans, an Owner can add connectors (remote MCP servers on claude.ai) for the organization, and members connect them. The command `claude mcp add --web` needs v2.1.332 or later on these plans.

After `Claude Code didn't find that address` or `Claude Code couldn't check this address`, Oren looks for the connector at claude.ai/customize/connectors. If it is there, he connects it and runs `/reload-plugins` or starts a new session. If it is missing, he asks an Owner to add it in **Organization settings > Connectors**, then reruns the command. A related message, `claude.ai doesn't list`, means he runs the command again once his organization has added the connector.